An aquarium shop's tank-monitoring agent should tell staff in Slack when a reading drifts. Its developer already has an incoming-webhook URL from an older script, and he plans to store the secret part of that URL where Claude Managed Agents keeps credentials.

That plan can't work. A Managed Agents vault shows the sandbox an opaque placeholder for an `environment_variable` credential and substitutes the real value as the request leaves, but only in headers and body. A secret embedded in the URL path is never substituted. Slack incoming-webhook URLs carry their secret in the path, so they can't be vaulted, and the same goes for any other path-secret endpoint.

Header-based authentication is the way around it. For Slack, he stores a bot token as the vault credential, lists the Slack host he calls in its `allowed_hosts`, and has the agent call `chat.postMessage` with the token in the `Authorization` header.